An administrator who wants to know whether a plugin marketplace will synchronize into claude.ai can test it first, with nothing connected and nothing saved. The marketplace directory is zipped and sent with a `POST` request to `/v1/organizations/plugin_marketplaces/validate_archive`. That route is the Plugins API's Validate Plugin Marketplace Archive endpoint. It is open to Claude Enterprise organizations only, and those with HIPAA readiness enabled are excluded.